**Q: A user sent me a screenshot from Claude Desktop on 3P telling them to have someone "set it up as a managed connector". I'm new to admin work here. What's it asking me to do?**

It's pointing to a swap that you can make as administrator. When a Claude Desktop on 3P (third-party) message about a plugin's remote MCP server says to "set it up as a managed connector" or to "add the connector for your organization", you can replace the plugin's server with an entry in `managedMcpServers`. Give the entry a `transport`, the plugin server's `url`, and either `oauth` or `headersHelper`. An entry whose `url` or name matches the plugin's server is used in its place.